**Q: Where does the code run in Claude Science?**

You choose the location through configuration. Claude Science is accessed directly through Claude, and its code execution tools can be configured to run in any of five places:

- isolated on your local computer
- in Anthropic's cloud
- on a lab Linux box
- on an HPC (high-performance computing) login node
- on your own compute cluster

Anthropic's cloud is therefore one option among several, and the other four run on machines that you or your lab already use.